**How do I get AI-generated lesson materials to sound like me and match how demanding my class is?**

Upload materials you have already made. Claude Academy's "AI Fluency for K-12 Educators" course advises teachers to share past work with the AI tool, and it lists unit plans, rubrics and strong examples. These help the AI match two things: your voice and your rigor.

For instance, when asking for a new practice set, you might include the plan for that unit, the rubric you grade with, and an earlier set that you consider strong. The AI then has your own work to match, alongside whatever you wrote in the prompt.